A database tutoring product receives a paused answer from Claude that includes the fragment "An ind". The developer's first idea is to paste that fragment into the conversation history so that Claude knows where it left off.

That step is wrong for Resumable Messages, the Claude API beta (header `resumption-2026-10-08`) that continues a long response with a resumption token. A paused response puts unfinished output in a separate field, `incomplete_content`:

```json
"incomplete_content": [{ "type": "incomplete_text", "text": "An ind", "citations": null }]
```

The field is for information only, and its items must not be sent back in `messages`. The token in `stop_details.resumption` stands for the incomplete block, and the API replays that block when the turn resumes. The tutoring app returns only the complete blocks from `content`, together with the token.